**Bundle (Claude Tag)**

A bundle in Claude Tag, the second generation of the Claude app in Slack, is a named set of things Claude uses for one kind of work. It holds connectors (services Claude reaches with a credential of its own), repositories, allowed domains, plugins (packages of skills), and instructions. Support triage is an example of the kind of work a bundle serves.